**The no-fire list in an Outcomes rubric**

A no-fire list is the part of a rubric that tells the grader what to ignore. It applies to Outcomes in Claude Managed Agents (beta), where a grader agent reviews a writer agent's artifact after each turn. The rubric should spell out what is out of bounds and have the grader self-check every finding before raising it. Lacking such a list, the grader thrashes on style nits, pre-existing issues and scope creep.